**I'm new to cold email and always start by complimenting the prospect's business. Does that pass outreach-composer's test for robotic copy? What else gets flagged?**

An opening compliment fails. The outreach-composer skill in Anthropic's Small Business plugin checks drafts with a "slop test" for copy that reads as machine-written, and it lists four fastest checks. An opening compliment about the prospect's business gets deleted, since everyone does it and everyone recognizes it. Any sentence the owner wouldn't say out loud gets rewritten. A message that could go to any other company with two words changed is judged not personalized. Any phrase the owner has never used in their life gets cut.